`SameSite=None` and `Secure` are the cookie attributes that a Zoom App must set, according to the Zoom plugin's Zoom Apps security guide (anthropics/knowledge-work-plugins). The app runs in Zoom's embedded browser, a different origin. If `SameSite=None` is missing, the browser won't send cookies to the app's server and sessions break silently. `SameSite=None` in turn requires `Secure`. With Express `cookie-session`:

```javascript
app.use(require('cookie-session')({
  name: 'session',
  keys: [process.env.SESSION_SECRET],
  maxAge: 24 * 60 * 60 * 1000, // 24 hours
  sameSite: 'none',  // REQUIRED - Zoom embeds your app cross-origin
  secure: true       // REQUIRED - SameSite=None requires Secure
}));
```